A podcast network's agent hands show notes, chapter markers and guest bios to helper agents. The developer sees it go quiet while they work, and later accept a bio written about the wrong guest because the helper was never told the episode number.

Claude Fable 5 on Claude Platform can be steered here with two sentences about subagents, the helper agents that a main agent dispatches:

```text
Delegate independent subtasks to subagents and keep working while they run. Intervene if a subagent goes off track or is missing relevant context.
```

The instruction asks for three things. Independent subtasks go to subagents. The main agent continues its own work in the meantime. It steps in under two conditions, a subagent drifting off track or a subagent lacking context it needs, which covers the missing episode number.